The file `cost_optimization/assets/policy_manual.md` in Anthropic's claude-cookbooks GitHub repository is sample data. It is written as an internal "Auto Claims Adjudication Manual" for Acme Insurance, a made-up insurer. Section 6 sets out an invented authority and approval matrix for claims roles, from Adjuster I up to the Large Loss Committee, along with escalation and reserve rules. Section 7 holds customer letter templates with bracketed placeholders such as `[CLAIM #]` and `[AMOUNT]`. Section 8 covers regulatory and timeline requirements for claims handling.